**Wrote my own streaming parser. It only saves a block once some text has arrived for it. Any risk there?**

Yes, on Claude models with preserved thinking such as Claude Opus 5.5. A thinking block can finish with no text at all:

```json
{ "type": "thinking", "thinking": "", "signature": "..." }
```

That block is complete, because its `signature` holds the reasoning in encrypted form. A hand-written parser like yours can drop it, whereas the SDK's stream helpers keep it.

The damage depends on how many go missing. If your code skips every empty-looking block, Claude loses that reasoning. If it skips only some, it leaves a gap, and the thinking after the gap becomes invalid. Later filters that discard "empty" blocks cause the same two outcomes, so store these blocks and send them back.